**Does anything in the MCP tunnel chart renew the proxy's TLS certificate automatically if I issued it from our own root?**

Nothing does. When a Claude Enterprise MCP tunnel uses the "Your own server certificate" option, the deployment runs neither the setup component nor a renewal job. That option is for cases where the certificate authority's key must stay out of the deployment, and the trade-off is that you issue the proxy's certificate and you renew it. Track the expiry date of `tls.crt` and renew it yourself before that date arrives. This also applies if you deploy with `kubectl apply` or Kustomize, since those two methods require "Your own server certificate".